Setting `ExpiresInSeconds` on `anthropic.FileUploadParams` gives a Claude Files API upload an expiry. In the Go SDK (1.65.0 or later, through `client.Files` with no beta header), the number of seconds is wrapped with `anthropic.Int`:

```go
temporary, err := client.Files.Upload(ctx, anthropic.FileUploadParams{
    File:             anthropic.File(report, "report.pdf", "application/pdf"),
    ExpiresInSeconds: anthropic.Int(86400),
})
```

Here `report` is an opened file, and 86,400 seconds is one day. The value is chosen at upload and can't be changed later. Expiry isn't a guaranteed-deletion control.